Six tools come with the Claude marketplace connector that links Claude to the ChEMBL Database, where bioactive drug-like compounds are held with quantitative binding and functional data against biological targets. The tools with "search" in their names are `compound_search`, `drug_search` and `target_search`. The remaining ones are `get_admet`, `get_bioactivity` and `get_mechanism`. All six belong to the ChEMBL Connector, which the marketplace lists as "ChEMBL".